**`incomplete_content` and streaming**

`incomplete_content`, the list that shows a paused response's unfinished block, isn't filled by a stream. Under Resumable Messages (Claude API, beta), a stream marks the block itself when it closes:

```sse
event: content_block_stop
data: {"type": "content_block_stop", "index": 1, "incomplete": true}
```

The SDK's streaming helpers move a block marked this way from `content` to `incomplete_content`. Code that parses the events directly has to leave the block out of `content` on its own.